**First try with `drop_block` in the Python SDK printed zero transformations. Did I put the setting in the wrong place?**

Probably not. A first turn has no earlier thinking to send back, so `input_transformations` comes back empty. Compare your call with this one, which uses the beta header on Claude Opus 5.6:

```python
client = anthropic.Anthropic()

response = client.beta.messages.create(
    model="claude-opus-5-6",
    max_tokens=16000,
    thinking={
        "type": "adaptive",
        "block_binding": {"prefix_mismatch_behavior": "drop_block"},
    },
    messages=[{"role": "user", "content": "Is 1009 a prime number?"}],
    betas=["thinking-binding-controls-2026-08-01"],
)

print(len(response.input_transformations or []))
```

The setting sits inside `thinking`, under `block_binding`. It matters when a request sends back thinking blocks that fail the prefix check because `system`, `tools`, or an earlier message changed. The Claude API then drops those blocks and the request succeeds. They aren't billed, but dropping them can cost more.